**Worked example: a minimal `gateway.yaml` for the Claude apps gateway**

A team wants Claude Code traffic to reach Amazon Bedrock through the Claude apps gateway, Anthropic's self-hosted sign-in and routing service. This file is the minimal configuration:

```yaml
listen:
  host: 0.0.0.0
  port: 8080
  public_url: https://claude-gateway.internal.example.com

oidc:
  issuer: https://login.example.com
  client_id: 0oa1example2
  client_secret: ${OIDC_CLIENT_SECRET}
  allowed_email_domains: [example.com]
  userinfo_fallback: true

session:
  jwt_secret: ${GATEWAY_JWT_SECRET}
  ttl_hours: 1

store:
  postgres_url: ${GATEWAY_POSTGRES_URL}

upstreams:
  - provider: bedrock
    region: us-east-1
    auth: {}

auto_include_builtin_models: true
```

Since `0.0.0.0` isn't a loopback address, `public_url` is mandatory here. It feeds the identity provider's `redirect_uri` and the discovery document. Under `oidc`, the issuer has to serve `/.well-known/openid-configuration`, the domain list turns away id_tokens from outside the organization, and the fallback helps when an id_token lacks email or groups while doing no harm elsewhere.

The team generates `jwt_secret` with `openssl rand -base64 32`, and `ttl_hours` sets the session lifetime. All three secrets arrive through `${ENV_VAR}` expansion, so the file can live in version control.

An empty `auth` selects the AWS default credential chain: IRSA, an EC2/ECS task role, environment variables, or `~/.aws`. IRSA on EKS, an ECS task role or an EC2 instance profile is preferred over static keys.

The last line lets a built-in catalog translate model names per upstream, mapping `claude-opus-4-8` to `us.anthropic.claude-opus-4-8`, for example. To expose only specific models, the team would set it to false and add a `models:` list. Provisioned-throughput ARNs, non-US regions, or Opus 5.6 and Sonnet 5.6 call for a `models` block.